**Forum thread: "Where do I put my key, and where does the workspace go?"**

*Question.* I am writing my first Python script against the Claude API. Should the API key go in the source file? Also, my key is not scoped to one workspace. How do I say which workspace I mean?

*Accepted answer.* Keep the key out of the file. After `pip install anthropic`, two lines give you a working client from the Anthropic Python SDK:

```python
import anthropic

client = anthropic.Anthropic()
```

Called with no arguments, the constructor looks to your environment for credentials, and that is the preferred way to work during local development. Any one of three things will satisfy it:

- an `ANTHROPIC_API_KEY` environment variable,
- an `ANTHROPIC_AUTH_TOKEN` environment variable,
- a profile from `ant auth login`.

You will also see `anthropic.Anthropic(api_key="your-api-key")` in examples. That form is for the case where your program must inject one specific key. It is not a reason to hardcode a key in a script.

Your second question is answered by a header. When a key is not scoped to one workspace, put the workspace ID in `anthropic-workspace-id` and hand it to the constructor through `default_headers`:

```python
client = anthropic.Anthropic(default_headers={"anthropic-workspace-id": "wrkspc_..."})
```

Replace `wrkspc_...` with your own workspace ID. This call has no `api_key` argument either, so you do not have to give up environment credentials to name a workspace.